A 200ms debounce governs search-as-you-type in Canopy, the JIRA-like project management app specified for an autonomous coding agent to build. Pressing Cmd+K brings up the search box, and matches come back highlighted under three headings: Issues, Projects and People. For structured queries there is an advanced mode with a JQL-like input, a tooltip explaining the syntax, recent searches and a save-as-filter option. `prompts/canopy/BUILD_PLAN.md` in Anthropic's archived anthropics/riv2025-long-horizon-coding-agent-demo repository defines this feature as global search.